**Q: I'm new to this. If a hook runs on my machine during a Claude Desktop session, does its network traffic go through the company proxy automatically?**

Only if the program cooperates. In Claude Desktop on 3P, sessions in the Claude and Code tabs are run by the agent, which is the Claude Code engine. When the agent launches a program on the device, such as a hook, it passes along the environment variables `HTTPS_PROXY`, `HTTP_PROXY` and `NO_PROXY`.

A program that honors those variables routes its traffic by them. One that doesn't honor them connects directly if the network allows it. To rule out that direct path, block direct egress at the firewall or secure web gateway and allow only the proxy.